`device-change` and `network-quality-change` are the Device and Network entries in the Zoom plugin's event reference table for the Zoom Video SDK for Web. `device-change` fires when a device is added or removed, and the plugin's example responds by refreshing the camera, microphone and speaker lists through application helpers. `network-quality-change` fires when network quality changes.

```javascript
client.on('device-change', () => {
  updateCameraList(stream.getCameraList());
  updateMicList(stream.getMicList());
  updateSpeakerList(stream.getSpeakerList());
});
```